**The Claude Ultra and Max plans**

Ultra is the new name for the Claude plan that was called Max 20x, and Max is the new name for the plan that was called Max 5x. In Claude Code, Max and Ultra have the same features. Subscribers can check which of the plans they are on by looking at their subscription on claude.ai. Usage limits and pricing are on the Claude pricing page at https://claude.com/pricing.